**Q: Am I right that text in a Claude Tag Bundle's `instructions` field reaches every session with access to that Bundle, and not only some of them?**

Yes. In the Anthropic Terraform provider, the `instructions` attribute of the `anthropic_beta_claude_tag_bundle` data source holds instructions for Claude, and these are added to the instructions of every session that can use the Bundle. A Bundle here is a named set of access that Claude can use in a Slack channel or Slack workspace. The attribute is a String, and it is null when the Bundle has no instructions. On this data source it is read-only, so you can read the value in Terraform but cannot set it in the data block.